A cleanup script that removes projects in the new projects experience, or their files, through the Compliance API may get a 503 `overloaded_error` saying the delete never ran. The script should back off exponentially and try again only if the `x-should-retry` header is `true`, and it should expect that the wait may be long. With `false`, another attempt gets an identical answer. This case affects `DELETE /v1/compliance/apps/projects/{project_id}` and `DELETE /v1/compliance/apps/chats/files/{claude_file_id}`, and the script can recognize it by the value `deletion_not_run` in `error.details.error_code`.